Three iterations is the limit that a Claude Managed Agents (beta) outcome gets when you set none. An outcome is a goal that the agent revises toward while a grader scores each iteration against a rubric. The limit can go as high as 20. To change it, add an integer such as `"max_iterations": 5` to the `user.define_outcome` event; the `max_iterations` field is optional.